**Q: CRM connector shows an auth banner. Should a Small Business plugin skill switch straight to CSV?**

Not yet. Anthropic's Small Business plugin covers this case in `small-business/shared/crm-of-record.md`, which says: "An auth banner is not an outage." An authentication notice on its own is not treated as proof that the CRM can't be reached.

The file tells skills to probe first with one cheap read against the CRM. That probe comes before the skill declares the CRM unavailable and before it falls back to working from CSV data. The order is therefore probe first, and fall back afterward if the CRM really is unavailable.